**Troubleshooting: a 400 error on a Claude request that forces a tool call**

*Symptom.* A tool use request to Claude fails with a 400 error. The request sets `tool_choice`, the parameter that controls how Claude calls the tools it is given, to `{"type": "tool"}` or `{"type": "any"}`.

*Cause.* Those two values force a tool call: `tool` makes Claude always use one particular tool, and `any` makes Claude use some provided tool without dictating which. Claude Opus 5.5, Claude Sonnet 5.5 and Claude Fable 5.1 do not accept either value and answer with a 400. The third value, `auto`, only lets Claude decide whether to call a provided tool, and it is not a forced choice.

*Fixes while staying on Opus 5.5, Sonnet 5.5 or Fable 5.1.* Three alternatives are available:

1. Send `tool_choice: {"type": "auto"}` and write an explicit instruction that names the tool Claude should use.
2. Add `"strict": true` to the tool definition.
3. Use structured outputs, which are configured through `output_config.format`.

*Fix by changing model.* Claude Haiku 5.5 (`claude-haiku-5-5`) accepts both forced values, so the existing `tool_choice` setting can stay as written there.

*A related failure after switching to Haiku 5.5.* The response content is a list of blocks, each with a type, and Claude Haiku 5.5 may place thinking blocks ahead of the `tool_use` block that carries the tool call. Code that assumes the call sits first in the list can pick up the wrong block. Look for the block whose type is `tool_use` instead of relying on its position.